A QA lead finds that a testing plugin on her team's laptops changed overnight, though nobody installed anything. She asks the administrator why, and how to hold plugins still during a release week.

Claude Desktop v7.37095.0 (2026-11-24) introduced the behavior: local Code sessions began updating plugins automatically from marketplaces (plugin catalogs) that have auto-update on in Claude Code. Any one of three managed configuration keys also stops those updates:

- `disableAutoUpdates` set to `true`
- `disableNonessentialTelemetry` set to `true`
- `userPluginMarketplacesEnabled` set to `false`

The direction differs: the first two act when `true`, and the third acts when `false`. There is one exception for the administrator to check. None of the three stops the updates if Claude Code's own settings allow them, so if plugins keep changing after a key is deployed, those settings are the next place to look.